**Q: How long should credentials minted from a Claude Code self-hosted session token live?**

No longer than the token itself. Bound any credential you derive from `CLAUDE_CODE_SESSION_ACCESS_TOKEN` to the token's `exp` claim, or make it shorter. The `exp` value is a Unix timestamp; session tokens have a four-hour default lifetime and an eight-hour maximum.

Read `exp` from the verified payload rather than assuming a fixed duration, and use it as the ceiling. A shorter limit is worth considering, because a verified token stays valid until `exp` whatever has happened to the session, and Anthropic publishes no revocation feed for session tokens. This applies to self-hosted environments, which are in public beta on Team and Enterprise plans.